Lower Claude model tiers are not expected to succeed at an effort level where a higher tier just missed the eval's required score, so a cost search presumes them failed there and turns effort up on the higher tier. Two limits apply after some configuration has passed and set a cost bar, c*: the next setting must be projected cheaper than c*, and effort climbs no more than one or two notches, since extra effort improves quality too unreliably. This is the fail step of the model × effort cost walk, and its presumption is tier monotonicity.